Logs from a translation-workflow agent show the same "report your progress" instruction appended a dozen times in one long turn, because the code repeats it for as long as Claude stays silent.

Such reminders need a ceiling. On the Claude API they are turn-scoped system messages (`"clear_at": "next_user_message"`, with the beta `mid-conversation-system-clear-at-2026-08-21`) placed after tool results. If the turn stays quiet, the loop should stop sending them after two or three. One reason is model behavior: Claude Sonnet 5.5 can read frequent text after tool results as a prompt injection.

A counter enforces the cap. In this Python fragment, `quiet_steps` counts silent steps and `REMINDER` is the instruction text:

```python
MAX_REMINDERS = 3
if quiet_steps >= 5 and reminders < MAX_REMINDERS:
    messages.append(
        {"role": "system", "content": REMINDER, "clear_at": "next_user_message"}
    )
    quiet_steps = 0
    reminders += 1
```

`reminders` returns to 0 once Claude speaks.